**Caching checks in performance-optimization.md**

The last area of analysis in `performance-optimization.md` is Caching. That file is the example Claude Code custom slash command, a reusable markdown prompt, in Anthropic's CLAUDE.md guide. The heading has four entries for Claude to check, covering HTTP headers, the application layer, pure functions and static assets:

```markdown
### Caching
- Missing HTTP caching headers
- No application-level caching layer
- Absence of memoization for pure functions
- Static assets without cache busting
```